A clean eval audit, one that finds nothing wrong, is a valid result. An eval audit is the check that an eval's cases, harness, metrics and grader are sound before the eval is trusted to compare models, prompts or configurations on the Claude Platform. When those checks pass, the report says that things are fine. The auditor does not manufacture concerns to fill out the report or to give the review the appearance of having turned something up.